A policy that scans only `tool_result` blocks can miss tool output in Claude Code and Cowork, where a result that lands while Claude works on another thing can be delivered inside a `text` block of a `user` message. Under Inference hooks, a Claude Enterprise feature, results reach the AI security server solely through a subsequent prompt frame that returns them to Claude, and certain results come as placeholders or not at all. The earlier request announcing the call holds its arguments only; that request is the tool call frame.